**Headers to drop and add when calling Anthropic-managed Google Cloud without an SDK**

On Claude Models on Google Cloud (Anthropic managed), the URL itself identifies the Anthropic workspace, so a hand-built HTTP request omits `anthropic-workspace-id`. It omits `x-api-key` too, as this platform has no API keys. The credential is a Google access token, and it travels as a bearer token in the `Authorization` header.

```text
send:        Authorization: Bearer <Google access token>
do not send: x-api-key
do not send: anthropic-workspace-id
```